A home-brewing assistant gets questions about pressure, glass bottles and cleaning chemicals, so its developer keeps a text file of tricky prompts and runs them by hand against Claude Opus 5.5 (`claude-opus-5-5`). Forty prompts feel thin, and he wonders whether Anthropic has published results from its own checks on the model.

It has. The document to read is the Claude Opus 5.5 system card, which reports the model's safety evaluations. He can open it at:

https://www.anthropic.com/claude-opus-5-5-system-card

The model version is part of the address, and this card covers Claude Opus 5.5. That detail matters for the brewing assistant because Claude Opus 5.5 is a legacy model: it is still available, but Claude Opus 5.6 is the current Opus model and Anthropic suggests considering a migration. The same system card also records the deployment decisions for Claude Opus 5.5.